**Q: GDPR gives 72 hours for breach reporting, so I assume Anthropic's compliance-check skill wants a 72-hour notice clause from the processor?**

It aims for a shorter window. The 72 hours is the regulatory deadline that the controller has to meet, so the processor's notice must arrive early enough to make that possible. The Data Processing Agreement (DPA) checklist in the compliance-check skill of Anthropic's legal plugin verifies that the processor will notify the controller of personal data breaches without undue delay, ideally within 24-48 hours.

Among common DPA issues, the skill flags a breach notification timeline longer than 72 hours, because it may prevent timely regulatory notification. Its standard position is to require notification within 24-48 hours. The skill assists with legal workflows but does not provide legal advice.